Zip archives and individual file objects are the two forms in which Claude Platform accepts a custom Agent Skill upload. For a Skill directory named `financial_skill/`, this command builds the archive:

```bash
zip -r financial_skill.zip financial_skill/
```

Uploaded files are identified by the file name attached to them. A cURL request attaches it with the `;filename=` suffix, while the Claude SDKs take it through file name arguments.